**My code re-resolves the channel ID on every Claude Tag API 404. It does that for `environment_not_found` too and never recovers. Why?**

The channel ID isn't the problem. In the Claude Tag API (beta, Claude Enterprise organizations only), this `404` refers to a value in your settings:

```text
settings.environment_id: names no environment the organization can use
```

The environment setting names no environment or runner pool that your organization can use there. Correct `settings.environment_id` and leave the ID in the path alone.

The status makes it easy to misroute, because `environment_not_found` is the only settings and channel error that doesn't use `400`. Check `error.details.error_code` before your generic `404` handling runs, and treat this code as a settings mistake.